**Detecting refusals without matching text (Claude Agent SDK, TypeScript)**

Code that needs to recognize a refusal does not have to search the error content for particular words. From release 0.3.162, the Claude Agent SDK for TypeScript put structured fields on refusal error messages, both on the assistant message and in session transcripts. One field is `stop_details`, and the other is `stop_reason`, whose value for these messages is `"refusal"`.